**Getting Claude to go beyond the minimum**

*I want a rich, feature-packed dashboard from Claude. Is a one-line request enough for it to work that out?*

Ask for the extra work directly. With current Claude models, including Claude 4.6 and later and Claude Haiku 4.5, you should explicitly request anything beyond what a task strictly requires instead of relying on inference from a vague prompt. This prompt is less effective:

```text
Create an analytics dashboard
```

This one is more effective:

```text
Create an analytics dashboard. Include as many relevant features and interactions as possible. Go beyond the basics to create a fully-featured implementation.
```

The second version names the ambition, covering features, interactions and completeness, that the first leaves unsaid.